A children's science site answers questions with Claude and used to display `completion.completion`, a single string returned by Text Completions, the older prompt-string interface. That interface is removed in version 1.x of the `anthropic` Python SDK. After changing the call to `client.messages.create()`, the developer cannot find an equivalent string on the result.

A Messages API reply keeps its output in `message.content`, as blocks that each have a `type`. The replacement for `completion.completion` is to pick the blocks whose type is `"text"` and join their `.text` values:

```python
message = client.messages.create(
    model="claude-opus-5-6",
    max_tokens=256,
    messages=[{"role": "user", "content": "Why is the sky blue?"}],
)
print("".join(block.text for block in message.content if block.type == "text"))
```

The joined value is one string, which the page template can show where the old field went.